**Q: I assumed Claude's Planday tools were read-only when it comes to shifts, so it can show me the rota but not change it. Have I got that wrong?**

You have. The early-access Planday integration for Claude has five shift-related tools, and only one of them, `list_shifts`, is a listing tool. The other four are `create_draft_shift`, `assign_shift`, `publish_draft_shifts` and `approve_shift_swap`, which as their names indicate cover drafting a shift, assigning it, publishing drafts and approving a swap. The marketplace listing describes the scheduling capability as viewing, creating, assigning and publishing shifts by department, employee or date, and it says every action respects your existing Planday permissions.